When estimating prompt cache hits on the Claude API, a developer should expect to lose the whole cache whenever top-level effort, the thinking budget or the thinking type differs from the previous request. The reason is that these settings belong to the prompt, so altering them alters what is cached. Cached messages miss, and on some models cached tools and the system prompt can too, after a change to `budget_tokens` or `thinking.type`.